# Troubleshooting: Compliance API settings in Claude Enterprise

These entries cover access problems on the **Organization settings > API** page, where a Claude Enterprise organization enables the Claude Compliance API (the API that feeds Claude activity to security and compliance platforms) and creates access keys for it.

**Symptom: the API page does not appear in my settings.**
Check your role. The page is hidden from Admins entirely. Ask the Primary Owner or an Owner to do the work.

**Symptom: the page opens, but there is no Compliance API toggle.**
This is expected for an Owner. Owners can view the page, but the toggle is reserved for the Primary Owner, the one role that can turn the API on or off. Send the request to that person.

**Symptom: our organization is linked to a parent organization, and we can't work out who enables the API.**
The Primary Owner of the parent organization enables it. That setting then applies to every linked organization.

**Symptom: I can't find where keys are made.**
Key creation is on the same page as the toggle. Look under **Keys** and click **"+Create key"**.

**Symptom: my key covers one organization, but I wanted all of the linked ones.**
A key created by an Owner is limited to that Owner's own organization. Creating a key that covers every linked organization is something the Primary Owner can do, so ask the Primary Owner to create one and use it for the integration.